Fatima runs infrastructure for a small startup. Her Claude Code deploy shortcut always needs a service and an environment, followed by some option flags, and she wonders how a fixed template can hold more than one flag at the end.

The command-development skill in Anthropic's plugin-dev plugin shows that a slash command, a Markdown file holding a reusable prompt, can mix positional and remaining arguments. Positional placeholders such as `$1` and `$2` stand for the values typed after the command name. The skill's example prompt is:

```markdown
Deploy $1 to $2 environment with options: $3
```

and it is invoked like this:

```
> /deploy api staging --force --skip-tests
```

The skill gives the expansion as "Deploy api to staging environment with options: --force --skip-tests". In that example `$1` is api, `$2` is staging, and `$3` takes both trailing flags.